`deniedMcpServers` is the Claude Code setting that blocks specific MCP (Model Context Protocol) servers. When an entry sits in managed settings or in user settings (`~/.claude/settings.json`), it blocks any matching server that Claude Code loads itself. That reach covers servers defined in an organization's `managed-mcp.json` file, servers listed under the `managedMcpServers` setting, and the claude.ai connectors that Claude Code fetches on its own.

```json
{
  "deniedMcpServers": [
    { "serverName": "filesystem" }
  ]
}
```